A legal team working in Claude Cowork can have Claude learn its commercial contracts practice by interview and then write the result up as a team practice profile. The team answers questions about how it works, and Claude produces the profile. This interview is started with the `/cold-start-interview` skill, one of the commercial-contracting skills included in the Commercial Legal plugin.